Members of a language-learning app's content team now use the new connectors, so the platform engineer wants to remove the older Helm release that linked Claude to the lesson database.

For a replaced MCP tunnel marked "This is a beta tunnel" in Claude Enterprise, the Helm steps scale the deployment to zero, wait for the gateway pods to disappear, and only then uninstall:

```bash
kubectl -n mcp-tunnel scale deployment/mcp-tunnel --replicas=0
kubectl -n mcp-tunnel wait --for=delete pod --timeout=330s \
  -l app.kubernetes.io/instance=mcp-tunnel,app.kubernetes.io/component=gateway &&
  helm uninstall mcp-tunnel -n mcp-tunnel
```

The name `mcp-tunnel` is the default; the engineer substitutes the old install's own name if it differs and never uses `mcp-tunnel-3`, which is the new install. Should the wait time out, `kubectl -n mcp-tunnel get pods` shows whether a pod is stuck, and that check comes before rerunning the commands. Each install of the old tunnel gets the same treatment.